A customer-newsletter agent has paused before a tool call that targets the wrong mailing list. The developer wants to refuse it and also explain the mistake.

In the terminal view of `ant beta:sessions connect` (`ant` CLI 1.32.0 or later), a waiting call changes the input line to **Allow tool call?** In Claude Managed Agents this happens under an `always_ask` policy, or under an `auto` policy when the server reaches no determination about the call. Three choices are offered: **Yes**, **No**, and **No, and tell the agent why**.

The third one fits here. The developer selects it and types "Use the spring subscribers list instead." The CLI sends the decision as a `user.tool_confirmation` event and places the typed reason in that event's `deny_message` field. **Yes** and **No** are sent as the same event type.